After porting an agent from direct model calls to Claude Managed Agents, a team looks for the per-loop token setting it used before and cannot find it. That setting was a task budget, an advisory beta feature that is offered through the Messages API on select models and is not available in Managed Agents. For the ported agent, the feature to reach for is session budgets, which cap spend in Managed Agents.